**My understanding is that the Dragonboat plugin for Claude is read-only. True?**

That's mistaken. The Dragonboat plugin exposes six tools for creating things, each with a name that begins with `create_`:

```
create_capability
create_customer_request
create_entity_comment
create_objective
create_portfolio_item
create_solution_request
```

As the names indicate, they cover capabilities, customer requests, comments on entities, objectives, portfolio items and solution requests. Two of the six concern requests, `create_customer_request` and `create_solution_request`. These tools appear in the plugin's Claude marketplace listing next to its get, link, promote and search tools, and using the plugin requires a Dragonboat account with MCP enabled.